`Image was too large` is a Claude Code error meaning a pasted or attached image exceeds the API's size or dimension limits. It can appear in forms such as these:

```text
Image was too large. Double press esc to go back and try again with a smaller image.
API Error: 400 ... image dimensions exceed max allowed size
```

Resize the image before you paste it, or take a tighter screenshot of the relevant region instead of the full screen.